**`mcp__<server>__<tool>` versus `host.mcp(...)`**

`mcp__<server>__<tool>` and `host.mcp("<server>", "<tool>", ...)` are two ways that a connector (MCP server) call surfaces in Compliance API local session transcripts for Claude Enterprise organizations. The first is a tool name: Cowork and Claude Code put it in the `name` of the `tool_use` block, so the name identifies the connector. The second is an example of code: Claude Science calls connectors from code that it runs through its `repl` tool, so no block is named after a connector. For Claude Science, parse the `input` string and match on the code inside.